**An exported token that never gets sent (PHP and Ruby)**

Exporting a token alongside a key leaves the token unused if the client is built with no credential. In the PHP and Ruby SDK releases for Claude API version `2026-10-21`, such a client sends the key, PHP's `authToken` property reads empty, and Ruby's `client.auth_token` reads `nil`. Each SDK reports this once per process: Ruby with `Kernel#warn` on standard error, PHP with `error_log()`, which repeats on every request under a web server. Removing the unneeded variable ends the message:

```text
Anthropic: ANTHROPIC_API_KEY and ANTHROPIC_AUTH_TOKEN are both set. Using ANTHROPIC_API_KEY.
```